**Briefing: The Numbers in Vanta's Claude Case Study**

Vanta is a cybersecurity company that uses Claude to generate instructions for fixing failed compliance tests. Its Claude customer case study reports several figures, and each measures something different.

- **Over 10,000 customers.** This is the number of customers that Vanta's trust management platform helps to automate compliance frameworks like SOC 2 and ISO. The platform runs tests that verify security controls.

- **Approximately 15%.** Iccha Sethi, Vanta's VP of Engineering, said Claude beat other models by this margin in Vanta's evaluations. The comparison covered the test remediation use case focused on generating Terraform outputs, so it is a result for that code generation task, and Sethi's statement names no model version. It was the advantage that led Vanta to choose Claude for compliance remediation.

- **Less than a week.** Sethi gave this as the time needed to switch to Claude, counting from evaluation and testing through implementation. The case study's headline version is an implementation timeframe accelerated from weeks to days.

- **113% in 2 months.** This figure concerns Vanta's own staff and not its customers. It is the reported increase in internal developer adoption of AI tools.

- **30 to 130+.** Vanta's team Slack channel for AI experimentation grew across this range. The case study attributes the growth in internal adoption of AI tools to Vanta's success with Claude.